Once a global OpenTelemetry tracer provider is registered, a plain `anthropic.Anthropic()` client in the Python SDK records a span for each Claude request it sends (a beta feature). An application with several clients may want spans from some and none from another. The switch applies per client, so the global provider can stay in place. Build the client that should stay silent with `open_telemetry=False`.

```python
traced_client = anthropic.Anthropic()
untraced_client = anthropic.Anthropic(open_telemetry=False)
```